Adding 400 ranges and removing 100 in one write to a Claude organization's IP allowlist makes 500 changes, which the beta Admin API won't accept, because the ceiling is 450. Work in rounds instead, starting from a read and basing each later round on the previous response. New ranges should go in before the ranges that they replace come out. Keep your address listed throughout, as the intermediate lists are applied for real. Skipping the batching produces 400 `ip_allowlist_too_many_changes`.